**How to run Claude Code toward a completion condition with /goal**

Claude Code's `/goal` command keeps Claude working across turns until a condition that you state becomes true. That statement is called the completion condition.

1. **Decide what finished means.** Phrase the end state as something that is either met or not yet met. All tests passing is the example that Anthropic's Claude changelog gives.

2. **Choose where to run it.** The command works in three settings: in an interactive session, with the `-p` flag, and over Remote Control.

3. **Enter the command with the condition.** The changelog's terminal illustration uses this line:

```
/goal the tests pass
```

Here `/goal` is the command, and the words "the tests pass" are the completion condition.

4. **Let the loop run.** Claude does not stop after a single turn. It keeps looping for as long as the condition remains unmet.

5. **Check progress in the overlay.** As the work goes on, an overlay reports three figures: elapsed time, turns and tokens.

6. **Look for the result.** In the illustration, the terminal first shows the goal as not yet met and later shows "Goal achieved". The looping lasts until the condition is true, which in this example means until the tests pass.